**Q: We manage Claude Desktop's Bedrock proxy sign-in from the Enterprise Admin Console, and our devs also use Claude Code in the terminal. Anything to do before they update?**

Possibly one thing, depending on your sign-in flow. For Amazon Bedrock identity provider sign-in in Claude Desktop on 3P (third-party inference), add a second redirect URI before developers use Claude Code 2.1.336 or later when all three of these hold:

- You manage the configuration from the Enterprise Admin Console.
- Developers sign in to your organization from Claude Code in the terminal.
- The sign-in flow isn't `broker`.

If the flow is `broker` (the OS identity broker, set with `inferenceIdpAuthFlow`), Claude Code in the terminal can't use the proxy until you allow browser sign-in. The steps for allowing it include adding the redirect URI.